**Q: I keep seeing "IB Deck Checker" mentioned with Anthropic's finance agents. What does it actually do?**

IB Deck Checker is the title of the `ib-check-deck` skill, which ships inside the Pitch Agent plugin in Anthropic's GitHub repository anthropics/financial-services. It is a quality checker for investment banking (IB) presentations. Given a pitch deck or another client-ready presentation, Claude reviews it along four dimensions. The first is number consistency across slides, and the second is data-narrative alignment, meaning whether the written claims match the data behind them. The third is language polish against IB standards. The fourth is visual and formatting quality control (QC). Claude reads every slide and then reports its findings.